**EFS eligibility list: credential, approval and terms**

The EFS eligibility list is the list that a platform offering Enterprise Frontier Safeguards (EFS) on Claude Platform matches its customers against. Its download needs two things together: the organization is approved to offer EFS, and it has accepted the EFS terms. The credential also must not come from the platform's internal organization. Verify these points after a 404 on the newest list version or an empty `data` list, then ask the Anthropic account team if the error remains or the list is empty. Platforms whose customers apply to Anthropic directly should expect the 404.